Priyanka runs platform engineering at a logistics company. Her team has a non-human identity for its routing automation, and she wants to attach it to one more workspace in their Claude API organization without doing it by hand.

The Claude API's organization endpoints include one for this job, named "Add Workspace To Service Account":

```
POST /v1/organizations/service_accounts/{service_account_id}/workspaces
```

She replaces `{service_account_id}` with the ID of the service account that should get the workspace. The method is `POST`, and no workspace ID appears in the path.

Her choice of credential matters. The endpoint requires an OAuth access token with the `org:admin` scope. An Admin API key is not accepted, so if her existing scripts authenticate with one, she needs to obtain an `org:admin` OAuth token before making this call.